Ravi proposed a change to the messages that Model Context Protocol (MCP) clients and servers exchange. His proposal was accepted weeks ago, the prose is polished, and he wonders why it still isn't marked as done.

His proposal is a Standards Track SEP (SEPs are MCP's numbered proposals), and it falls under SEP-2484, a Final Process SEP created on 2026-03-27. SEP-2484 adds a conformance test requirement to the `Accepted → Final` transition. A Standards Track SEP that changes observable protocol behavior cannot be marked `Final` until a conformance scenario covering its normative requirements is merged into the conformance repository, accompanied by a traceability file that maps requirements to checks or documented exclusions.

Because a peer can detect Ravi's change in messages on the wire, the SEP stays at `Accepted` until that scenario and file are merged.